**Fetching Claude Desktop configuration without a browser sign-in**

Some deployments want Claude Desktop to get its configuration with no per-user sign-in and no browser step. The bootstrap server, a self-hosted HTTPS configuration endpoint, can instead trust a device or service account credential: an API-key header, a static `Authorization: Basic …` header, or a short-lived token that an on-device script retrieves from a secrets manager. The trade-off is that answers can't differ per signed-in user unless a header names that user. Setting `bootstrapHeaders` and/or `bootstrapHeadersHelper` next to `bootstrapUrl` selects this request-headers mode.